**Q: Can Claude keep notes for itself between conversations? What's the tool called?**

Yes. The feature is Claude's memory tool, and its tool type identifier is `memory_20250818`. It enables cross-conversation learning: a supported model such as Claude Sonnet 4.6 (`claude-sonnet-4-6`) can write down what it learns during one conversation so that the information is available for future reference in another. A useful comparison is a notebook in which Claude takes notes and later looks them up, as a person would. The notes are files under a `/memories` directory, and the tool is implemented client-side. The Claude Cookbook notebook "Memory & context management with Claude Sonnet 4.6" (published May 22, 2025) demonstrates it.